Owen founded a logistics company and is now selling it. Three arrangements worry him: his key software vendor's contract falls a little short of the dollar cutoff, a large warehouse services contract is about to be ended, and one customer has only a handshake deal. He asks his lawyer how these get handled on the buyer's contract list.

His lawyer uses the material-contract-schedule skill in the corporate-legal plugin of Anthropic's claude-for-legal repository. The skill applies the purchase agreement's Material Contract definition mechanically, but it tells Claude to flag three edge cases for human decision:

- a contract just under the dollar threshold but important to the business
- a contract that meets a prong (one test in the definition) but is being terminated anyway
- oral agreements or side letters that may or may not count

All three of Owen's arrangements fit these categories, so a person decides them.